An AI support agent can act as a company's brand mascot when it talks with customers, and Yasser Elsaid said a few users of his platform have done exactly that. He offered it as an example of how an agent's tone and personality can be customized in Chatbase, the Claude-powered customer support platform he founded, as reported in Anthropic's case study.